The `multiagent` field sits at the top level of `agents.create()` and `agents.update()` in Claude Managed Agents (beta), alongside `name`, `model`, `system` and `tools`. It declares which agents this agent may delegate to. It is not a tool and has no place inside `tools[]`. The Python SDK call below uses the `multiagent_20261001` type; on Amazon Bedrock the field takes only the `coordinator` type.

```python
lead = client.beta.agents.create(
    name="Engineering lead",
    model="claude-opus-5-6",
    system="Delegate code review to the reviewer.",
    multiagent={
        "type": "multiagent_20261001",
        "subagents": {"type": "enabled", "predefined_agents": [reviewer.id]},
        "workflows": {"type": "disabled"},
    },
)
```